**Subscribing to MCP server events from the terminal**

The Events extension of the Model Context Protocol is found only in protocol version 2026-07-28 and later, so using it requires a modern-era connection: put `protocolEra: "modern"` on the server's entry. Once connected to a server that offers the extension, you can see its event types, subscribe by either poll or push, and read the status and occurrence log of every subscription. The place for this is the MCP Inspector TUI's Events tab, opened with `e`.